# Review checklist for the blocks in `differentiation.json`

This checklist is for reading over `differentiation.json`, the single file behind the teacher plan and three tier worksheets of the `k12-lesson-differentiation` skill in anthropics/k12-teacher-skills. A scaffold is a support block placed with a task, and task text is stored once in the file's `shared` block.

**Scaffold order in each tier document**

- No task has more than one scaffold block. Several supports for task N are merged into one labeled block, so "Before Task N" never appears twice.
- Each scaffold comes first and the task, pulled by its key, comes second. A scaffold found after its target task breaks the required order.
- The scaffold and its task are adjacent, with no other block separating them.

**Tier-specific material**

- The Above extension and any Above-only sub-question stand as their own headed blocks.
- Shared task text has not been edited to fit in a tier-only task.
- Scaffolds for the Below tier comply with rule R4.
- The extension for the Above tier passes the quality test of rule R7.
- All student-facing blocks respect the asset framing rules in `references/output.md`.

**Prose limits, Word path only**

On the Word path, where a renderer reads the file block by block, three more checks apply.

- Every `paragraph` and `labeled` block has 3 sentences or fewer. A scaffold written as a `labeled` block falls under this cap even when it merges several supports.
- Any aside of more than one sentence has been given a `callout` block to itself.
- The standard appears as a quotation exactly once, in the target-standard callout taken from `shared`.